The `initiate` command in the equity-research plugin of anthropics/financial-services, Anthropic's Claude for Financial Services repository, accepts a company ticker as its argument. The command's frontmatter advertises this with a hint:

```yaml
argument-hint: "[company ticker]"
```

Supplying the ticker is not required for the command to proceed. Its instructions to Claude read: "If a ticker is provided, use it. Otherwise ask the user which company to initiate on." The company identified either way becomes the subject of the initiating coverage report.